# Timeline: what each log read covers

This walkthrough follows one tab in a session with the Claude API's browser use tool. The application has switched on two members that are disabled by default:

```json
{
  "type": "browser_toolset_20260801",
  "configs": {
    "read_console": { "enabled": true },
    "read_network": { "enabled": true }
  }
}
```

**10:00.** A person opens a reporting dashboard, which makes a dozen requests while loading.

**10:05.** The application's browser automation attaches to that tab. Recording begins at this moment.

**10:06.** Claude calls `read_network` and the result is empty. The 10:00 requests happened, but they came before attachment, so no entries exist for them. Emptiness here is no evidence that the tab was quiet.

**10:07.** Claude clicks "Refresh", and a spinner appears and stays.

**10:08.** A second `read_network` call returns text with one line per request made since the 10:06 read. Each line gives the method, URL, status, MIME type and timing, and one shows a failing status. The cause is visible without a series of screenshots. One URL carried a token in its query string, and the application masked it before returning the text.

**10:09.** Claude calls `read_console`. The reply is again text, one line per entry, where an entry is a log message, a warning or an error. An error line reveals the script failure that left the "Export" button unresponsive. One very long entry was cut short by the application.

**10:10.** A third `read_network` call omits the failure seen at 10:08, because a read returns only what accumulated after the previous read of the tab.

The masking and truncation are the application's work. Both logs are controlled by the page and frequently contain secrets, so credential-like values that shouldn't enter Claude's context are redacted before the result is sent.